A search through the deployment repository of a food-truck ordering startup turns up two similar names, one ending in "proxy" and one in "gateway". The developer, who wants to change how Claude's requests get routed to the menu MCP (Model Context Protocol) server, isn't sure which one to edit.

They are one component. In MCP tunnels on Claude Platform (research preview, access by request), the proxy is Anthropic's routing container, and its name depends on where you meet it:

| Name | Where it appears |
| --- | --- |
| `mcp-proxy` | image name, Compose service name, Helm container name |
| `mcp-gateway` | the config path inside the container, `/etc/mcp-gateway/config.yaml`; it corresponds to the Helm values prefix `gateway.config.*` |

Under Helm, the proxy's settings are therefore the `gateway.config.*` values, and the container they affect is the one named `mcp-proxy`.